A high-volume email-triage service is about to start sending its safety records to the company's own bucket with zero retention at Anthropic. The on-call engineer wonders whether to retune prompts, resize the request throttle or warn anyone about a larger bill.

The change she is preparing for is Enterprise Frontier Safeguards (EFS), in beta for eligible organizations using Claude's most capable models. EFS leaves model behavior, API pricing and rate limits as they were, so the prompts and the throttle settings don't need adjusting on its account. Anthropic adds no charge for EFS.

One cost does appear, on a different invoice. The bucket that holds Sealed Safety Data (encrypted prompts, responses and model reasoning) is ordinary storage in the company's cloud account, and the cloud provider bills for it as usual. That billing includes reads, writes and data egress.